Forty-three thousand Australian dollars appears in a Business Pulse report as `AUD 43k`, and 1.2 million pounds sterling as `GBP 1.2m`. The pattern is the ISO currency code first, then the figure without needless decimals. A lone `$` or other bare currency symbol is not allowed. Claude is told to read the code from the `## Business context` block and use it wherever the `{{CCY}}` placeholder occurs in the output template for the business-pulse skill, which ships in Anthropic's Small Business plugin.